The Zoom Users API uses PUT, not PATCH, for four updates to a user: email, password, status and presence status. The partner-built Zoom plugin in Anthropic's knowledge-work-plugins repository lists them with the operation IDs below. Presence status can also be read, with GET on the same path that PUT updates.

```
PUT /users/{userId}/email            userEmailUpdate
PUT /users/{userId}/password         userPassword
PUT /users/{userId}/status           userStatus
PUT /users/{userId}/presence_status  updatePresenceStatus
GET /users/{userId}/presence_status  getUserPresenceStatus
```